**Q: Our analysts keep debating style details such as typeface, capitalization and backgrounds. What does Anthropic's strip profile skill tell Claude to do on the first page?**

The fsi-strip-profile skill, in the investment-banking plugin of the anthropics/financial-services repository, sets these rules for page one of a company profile. The font is Arial, unless the user or brand guidelines specify another. Quadrant titles use Title Case, so the heading reads "Company Overview" and not "COMPANY OVERVIEW".

Bullets open with a bolded key term, as in the skill's example "**Market Position:** Leading global manufacturer...". The background is white only, with no boxes, fills or shading. Section headers are bold and follow brand guidelines for styling, and the quadrants are to be equally sized and aligned.